`session.error` events are how a self-hosted Claude Managed Agents server signals a retry. Watch for those whose `retry_status` has the type `retrying`. The field is named `retryStatus` in the Java and PHP SDKs and `RetryStatus` in the C# and Go SDKs. The session's status doesn't help here: it stays `running` during retries, and a filter on `rescheduling` returns nothing because that status never appears.